**My process has no code and no brand files. Does a Claude Cowork skill still need all four parts to be valid?**

It doesn't. A Claude Cowork skill, the folder that teaches Claude how to do a certain kind of work, can use any combination of its four file types: instructions (the SKILL.md file), assets such as logos and templates, references such as examples of good output, and scripts for repeatable steps. Some skills consist of a SKILL.md file alone, which is perfectly fine for some processes. Others pair SKILL.md with a folder of brand assets, and others contain all four. Let the work decide the mix: include what the process needs and nothing more.